# Why a JSON schema is treated differently from a prompt under HIPAA readiness

A Claude API request can carry two kinds of text that look alike to a developer but are handled differently: message content and JSON schemas.

Message content means prompts and Claude's responses. In an organization with HIPAA readiness, the arrangement that pairs a signed Business Associate Agreement (BAA) with a HIPAA-enabled organization, this is where protected health information (PHI) typically appears. PHI includes any individually identifiable health information, and it also commonly shows up in attached images and PDFs, and in file names or metadata associated with message content. Workspace names, user information (name, email, phone number), billing data, and support tickets are not expected to hold PHI under the BAA.

Schemas follow another path. With structured outputs, or with tools that set `strict: true`, the API compiles the JSON schema into a grammar and caches it separately from message content. That cache does not receive the PHI protections given to prompts and responses. The restriction applies to property names, `enum` values, `const` values, and `pattern` regular expressions.

This fragment breaks the rule in both a property name and a `const` value:

```json
{
  "type": "object",
  "properties": {
    "dana_okafor_allergy": { "type": "string" },
    "patient": { "const": "Dana Okafor" }
  }
}
```

The next one describes the same shape and identifies nobody:

```json
{
  "type": "object",
  "properties": {
    "allergy": { "type": "string" },
    "patient": { "type": "string" }
  }
}
```

With the second schema, the patient's name travels in the prompt and in the response. Patient-specific information belongs only in message content, where HIPAA safeguards protect it.